**My logs show roughly 1 gap in 15 is a 10 to 20 minute break, and the rest are quick. The general rule says 1-hour cache. Still true on Claude Opus 5.5?**

Not for this pattern. Claude Opus 5.5 and Claude Sonnet 5.5 read the prompt cache at 0.05x the input price, which makes keep-alive requests (extra calls that refresh the 5-minute cache) cheap. When just 1 or 2 gaps in 20 fall between 5 minutes and an hour, and none goes much beyond half an hour, keep the 5-minute cache warm instead.

At default effort, Anthropic measured keep-alive requests costing 8% to 13% less than the 1-hour duration on Opus 5.5, and 8% to 16% less on Sonnet 5.5.